**Does Anthropic hand us an S3 bucket and key for Enterprise Frontier Safeguards, or is building those on us?**

Building them is on you. For customer-owned storage on Amazon S3 in Enterprise Frontier Safeguards (EFS, in beta), you create three things in your own cloud account: the S3 bucket, an encryption key, and roles. Each has a distinct job. The bucket holds the workspace's data, the key encrypts the bucket, and the roles are what give Anthropic access to it.

Each time Anthropic assumes one of those roles, your account's logs in AWS CloudTrail record it. You can also remove Anthropic's access later, although for Sealed Safety Data (encrypted prompts, responses, and model reasoning), requests in the affected workspace may then be refused until access is restored.